**Q: What comes back after I update a telemetry destination in the Claude API? I'd like to verify the change without guessing at field names.**

A successful call to the beta endpoint `POST /v1/organizations/telemetry_destinations/{destination_id}` returns status 200 with the `BetaTelemetryDestination` object, which describes your organization's OpenTelemetry export target. Its fields are:

- `id`, `type` (`telemetry_destination`), `created_at` and `updated_at`
- `display_name` and `endpoint_url`
- `header_names`, an array of strings
- `state` and `workspaces`, for example `{"type": "enabled"}` and `{"type": "all"}`
- `traces`, with `content_mode`, `enabled`, `endpoint_url` and `max_content_bytes`
- `delivery_health.traces`, with `last_error`, `last_error_at` and `last_success_at`

Headers appear in the response as names in `header_names`, so use that array to check which headers are registered after your update.